`block_binding` is an object inside the `thinking` configuration of a Claude Sonnet 5.6 request. Its `prefix_mismatch_behavior` field (Java, PHP: `prefixMismatchBehavior`; C#, Go: `PrefixMismatchBehavior`) lets a conversation go on after an edit to earlier turns that you couldn't avoid:

```json
"thinking": {
  "type": "adaptive",
  "block_binding": { "prefix_mismatch_behavior": "drop_block" }
}
```

With `"drop_block"`, the API drops the failing thinking blocks. This is a beta feature that needs the `thinking-binding-controls-2026-08-01` header. Keep the setting until the conversation ends, and treat it as a stopgap, since dropping blocks can raise output tokens.